**Where the MCP request-association rule was proposed**

The rule that a Model Context Protocol (MCP) server should make certain requests only in connection with a client request came from the MCP Transports Working Group, with Caitie McCaffrey as sponsor. Their Standards Track proposal, dated 2026-02-16, reached Final status as SEP-2260, "Require Server requests to be associated with a Client request." An implementer who needs today's binding rules should consult the current specification and its changelog, because SEP-2260 records the accepted design and was not updated for later changes.